Two gaps remain after a bank's tooling team delivers its LLM gateway configuration for Claude Code. The nightly build job that calls Claude Code has no gateway address or key, and an analyst who works in a Linux shell on her company Windows laptop doesn't get the settings that her colleagues received.

Each environment needs its own handling in a Claude Code gateway rollout.

For CI runners, the team sets `ANTHROPIC_BASE_URL` and the gateway credential directly in the runner's environment.

For the analyst, the Linux shell is WSL. On a managed Windows machine, Claude Code in WSL reads the Windows managed settings only if `wslInheritsWindowsSettings` is `true`. With any other state of that setting, the gateway address and credential configured on the Windows side don't reach her WSL sessions, so the team sets it to `true`.